**`asyncio.TaskGroup` with the Managed Agents session tool runner**

`asyncio.TaskGroup`, available in Python 3.11+, runs the beta session tool runner for Claude Managed Agents next to your own event loop. `runner.until_done()` becomes a task, your `follow_session` coroutine is awaited, and the task is cancelled afterwards. `run_tests` is a `@beta_async_tool` function.

```python
import asyncio
from anthropic import AsyncAnthropic

async def main() -> None:
    client = AsyncAnthropic()
    runner = client.beta.sessions.events.tool_runner(session.id, tools=[run_tests], max_idle=None)
    async with asyncio.TaskGroup() as group:
        running = group.create_task(runner.until_done())
        await follow_session(client)
        running.cancel()

asyncio.run(main())
```